A bootcamp instructor wants two visual aids for a full-stack lesson: one showing how the pieces of a React screen nest and share values, another showing what a request passes through on the server.

Anthropic's Playground plugin includes a code-map template for interactive architecture diagrams, each a self-contained HTML file with controls, a diagram and a copyable prompt. Two of its example topics match her lesson. A React component tree shows components, hooks, context and state. An API architecture map shows routes, middleware, controllers and models.

For the first aid she gathers her sample app's components, hooks, context and state. For the second she lists its routes, middleware, controllers and models. The template draws each component as a rounded rectangle with a title and its file path as subtitle, so students can find the matching file.